**I assumed any caching means my prompts get saved somewhere, which would rule out zero data retention. True for Claude's prompt caching?**

That assumption doesn't hold here. Prompt caching on the Claude API is eligible for zero data retention (ZDR), and eligibility covers both ways of turning it on: automatic caching, with one `cache_control` field at the top level of the request, and explicit caching, with `cache_control` on individual content blocks.

Anthropic does not store the raw text of your prompts or of Claude's responses, with two kinds of exception. One is when a model has its own data retention requirements that apply. The other is where storage is needed to comply with law or to combat misuse. ZDR restrictions also apply to the models designated as Covered Models.